**Your own plugin copy is passed over in the Claude Code Desktop app**

Suppose you keep a plugin in a skills directory (`~/.claude/skills/` or `.claude/skills/`) or supply one through `--plugin-dir`, and the Claude Code Desktop app loads a different plugin with that name. Check whether your organization mandates a plugin under the same name. In the Desktop app, precedence over both of those kinds of copy goes to the organization-required plugin.